**The `web_fetch_tool_result` block (beta Messages API)**

`web_fetch_tool_result` is a content block type accepted in a user message by the beta Create a Message endpoint of the Claude API (`POST /v1/messages`). Its schema name is `BetaWebFetchToolResultBlockParam`. Besides `type`, two fields are required: `content` and `tool_use_id`, a string. The `cache_control` and `caller` fields are optional. The `content` value takes one of two forms, either a `web_fetch_result` object or a `web_fetch_tool_result_error` object that carries an `error_code`.